**Q: First time setting up a weekly digest with Claude Tag. What should my setup message include?**

Specify three things: the day the digest should post, the time zone, and the sections your team wants in it. You send that message once in the team's channel, with Claude Tag present and the tracker connected, and it creates a routine, a scheduled task that Claude repeats each week. For example, you might ask for a Friday digest in your team's time zone, with one section for decisions and one for open items. Afterward, ask Claude to list the channel's routines and check the scheduled time to confirm the time zone.